**Planning memo: taking direct Claude API calls into a Google Cloud project**

Our application calls `api.anthropic.com` with an API key. That setup uses neither of the two Claude offerings on Google Cloud. Calls like ours can be moved from an existing Anthropic organization to Claude Models on Google Cloud (Anthropic managed), the offering in which Anthropic operates the Claude API. This memo lists what stays and what changes.

**What stays the same**

The request format matches the Claude API. Endpoints follow the `/v1/{endpoint}` pattern, `model` remains in the request body, and the version is still sent in the `anthropic-version` header.

**What changes**

1. *Destination.* Requests go to `claude.googleapis.com`. The URL includes our workspace ID and ends in a Claude API path, for example `.../invoke/v1/messages`.
2. *Authentication.* The offering uses Google Cloud credentials, including Application Default Credentials. Access comes from its own IAM (Identity and Access Management) roles: `roles/claude.admin`, `roles/claude.user` and `roles/claude.viewer`. The other offering, Claude Models on Google Cloud (Google managed), uses Agent Platform IAM roles, and access to each offering is granted separately.
3. *Organization.* The project gets a new Anthropic organization. By contrast, the Google managed offering involves no Anthropic organization and requires the Agent Platform API (`aiplatform.googleapis.com`) to be enabled on the project.
4. *Billing.* Charges arrive through Google Cloud Marketplace and appear on our Google Cloud bill. Charges for the Google managed offering would land on that bill too, as Agent Platform usage.